Idled, rescheduled, run started and terminated are the four session statuses that have a dedicated event data type in the Claude API's beta webhooks. A developer looking for them by name will find that all four begin with `BetaWebhookSessionStatus` and end with `EventData`:

```text
BetaWebhookSessionStatusIdledEventData
BetaWebhookSessionStatusRescheduledEventData
BetaWebhookSessionStatusRunStartedEventData
BetaWebhookSessionStatusTerminatedEventData
```